**Q: I've got a business document I'd love some AI help with, but I have a nagging feeling I should look it over before pasting it in. What exactly am I looking for?**

Read it through and mark anything you wouldn't want outside your business. Claude Academy's AI Fluency for Small Businesses course gives four examples of what to flag: names, contact details, payment information and proprietary pricing.

This review happens before you share anything with the AI tool. It belongs to Delegation, the course's term for deciding what to hand to AI, and here it means choosing which data is appropriate to bring and which stays protected. After marking, you make a copy of the document and strip those details from the copy.